**Separate buckets for safeguards and transcripts?**

*The Admin API has two storage fields, so I assumed two buckets when enabling Enterprise Frontier Safeguards (EFS) on an existing workspace. I'm on PHP.*

Use one bucket in both. `safeguards_storage` and `transcripts_storage` must name the same bucket, and they go in the single Admin API request that turns on EFS by attaching the bucket and turning off Anthropic Human Review.

In PHP, write `safeguardsStorage` and `transcriptsStorage`, which is also Java's spelling. C# and Go use `SafeguardsStorage` and `TranscriptsStorage`. That request also turns on Access Transparency, the Compliance API record of Anthropic personnel's access to your data, permanently for the workspace.